A developer who is removed from a Claude Platform organization and later re-invited has to create new API keys, because the earlier ones do not come back. A script that still holds one of the old keys needs a newly created key in its place. This behavior applies to personal keys: removal of the user from the organization archives them, and rejoining does not restore an archived key.